Priya sells handmade ceramics online and already uses Claude for her business. She wants help running ads on Facebook, Instagram and TikTok without hiring a marketer. Adspirer Social Ads, a listing in the Claude marketplace at claude.com/marketplace/plugins/adspirer-social-ads-connector, is aimed at this need. It is a paid social advertising agent that covers two ad platforms: Meta Ads, which means Facebook and Instagram, and TikTok Ads. The listing describes it as an AI performance marketer that works like a member of the user's team. To start, Priya opens the listing page and chooses "Add to Claude", which opens in a new tab.